Adaptive thinking is always on for Claude Fable 5.2 and Claude Mythos 5.2 on the Claude API. A developer using either model does not need to switch it on for a request, and it is not an optional mode. The control that remains is depth: the effort parameter sets how deeply Claude Fable 5.2 or Claude Mythos 5.2 thinks.